**Decision guide: four prompting questions for Claude 3-era models**

These answers follow the reference answers in the evaluation set of the Claude Cookbook's "Retrieval augmented generation" guide, published July 2, 2024. They describe practice as of that date.

**Am I ready to improve my prompt?** Three things should exist first: clear success criteria, ways to test empirically against those criteria, and a first draft prompt to improve. If one is missing, create it before tuning the wording.

**Where does the system prompt go?** The API decides. With the Messages API, pass it in the `system` parameter of the request. With the Text Completions API, write it into the prompt text itself, ahead of the first `\n\nHuman:` turn:

```
<system prompt text>\n\nHuman: <user input>\n\nAssistant:
```

**Should I use chain of thought?** Chain of thought (CoT) prompting asks Claude to work through its reasoning step by step before it answers. Weigh two factors together:

- Whether the task requires in-depth thinking, of the kind a human would need to work through.
- The latency implications of CoT for your application.

Looking at latency alone skips the question of whether the task is complex enough to warrant CoT at all.

**If I use CoT, how do I get Claude to show its reasoning?** For Claude 3-era models, combine CoT with XML tags such as `<thinking>` and `<answer>`. An instruction of this kind prompts the reasoning explicitly:

```
Before answering, explain your reasoning step-by-step in <thinking> tags
```

Structuring a prompt with XML tags and breaking the task into steps is related but is not the same technique. The specific combination uses the tags to have Claude explain its step-by-step thinking.